# The server side of MCP Enterprise-Managed Authorization

In the Enterprise-Managed Authorization extension of the Model Context Protocol (MCP), the organization's identity provider (IdP) decides who may reach an MCP server, and it expresses that decision in a token called an Identity Assertion JWT Authorization Grant (ID-JAG). Two products join the MCP client in this flow. The enterprise IdP is the issuer of the ID-JAG, and the MCP server's authorization server is the party that accepts it and returns an access token. Nothing requires these to be separate, as one product can hold both roles.

The MCP server's own part is small. It supports the extension by relying on an authorization server that accepts ID-JAGs. As an optional addition, it can integrate with IdP admin APIs by publishing a resource descriptor, so that enterprise administrators can configure access policies for the server from their IdP admin console.

The authorization server receives the ID-JAG at its token endpoint, where the client submits it under the grant `urn:ietf:params:oauth:grant-type:jwt-bearer`. Its authorization endpoint is not part of this exchange, because the client must not redirect the user there.

Once it holds an ID-JAG, the authorization server may need to connect the enterprise identity to an account it already knows, a task called account linking. Every ID-JAG has a subject claim, and that claim is the primary stable identifier for the user. An email claim may accompany it but is not guaranteed. The server falls back to email when matching pre-existing accounts, meaning those created before enterprise-managed authorization was set up.